**Q: I'm new to this. "Limited" networking in Claude Managed Agents sounds like no network at all. Can an agent still do real work that way?**

Yes. An environment is the sandbox configuration your agent's sessions run in, and `limited` networking lets you open only what the job needs. Three settings do the opening:

- `allow_package_managers: true` if the job installs packages.
- `allow_mcp_servers: true` if the agent declares MCP servers. Listing every MCP server domain in `allowed_hosts` works as an alternative.
- `allowed_hosts` for named hosts, including the sites that `web_search` or `web_fetch` must reach when those tools are enabled.

An agent that installs dependencies and talks to the GitHub MCP server, for example, needs the first two. Leave off whatever the job doesn't use.